Several paid timing runs can be approved at once by naming a budget: all runs within that amount are covered, while a run that would go beyond it is not. Where the user has given no yes, nothing billed is run. Approval is equally narrow when latency work on a Claude API application hands over to a sibling guide, since a yes there only gets it started and leaves its sign-offs and billed runs to be approved separately. These limits govern `/claude-api latency-optimize` in the claude-api skill.